Priyanka contributes to the Model Context Protocol (MCP) on weekends and keeps a private list of project rules that seem out of date now that the community has grown. She has raised them in scattered conversations, but nobody there seems responsible for rewriting the rules.

The group she needs is the MCP Governance Working Group. It is chartered as a Working Group, and its mission is to refine, document, and steward MCP's governance processes and community values. The group gives the project a single home for revising its governance documentation as the project grows. Priyanka's list concerns how the project is run, so it belongs with this group. If an item on her list turned out to be a protocol change, it would go through the SEP process and the relevant spec-producing Working Group, because the Governance Working Group never owns specification sections.